# Handoff note: the monthly Claude cost allocation job

Welcome to the allocation job. It reads a Usage and Cost Analytics API cost report grouped by claude.ai project and by our `cost_code` project tag, the label we put on each project so that departments can be charged. Both groupings are in beta and exist only for Claude Enterprise organizations with access to project tags.

**The check that runs first.** The job adds up `amount` over every row from every page, then sends the same request with both group-by values removed, which returns one row totaling the range. In the Python SDK:

```python
from decimal import Decimal

client = anthropic.Anthropic()
month = dict(
    starting_at="2026-11-01T00:00:00Z",
    ending_at="2026-12-01T00:00:00Z",
    limit=1000,
)
cost = client.beta.organization.analytics.cost

rows = cost.list(
    group_by=["claude_project_id", "tags.claude_project[cost_code]"], **month
)
grouped = sum(Decimal(row.cost.amount) for row in rows)
total = sum(Decimal(row.cost.amount) for row in cost.list(**month))
print(grouped, total)
```

Amounts are decimal strings in cents. The two figures should differ only by rounding in the last few decimal places. A larger gap needs an explanation before anyone is charged.

**The cost under no project.** Expect some cost with a `null` project. It includes part of what each claude.ai Research run costs and most usage from before reporting by project was available to us. Keep those rows in the sum, and agree with finance on how to treat them.

**Late tags.** Teams sometimes ask us to tag a project mid-month so that its earlier cost lands on their code. That does not work. Usage counts toward the value the project had when the usage occurred, so setting, changing or removing a tag moves nothing earlier. Ask teams to tag a project before work starts in it.